# Archive, Delete and Redact Compared in the Claude API Beta

The Claude API beta reference names three operations that are easy to confuse: archive, delete and redact. They are distinct endpoints that apply to different resources. This comparison covers session threads, which sit under a session, along with memory stores and the memories and memory versions that sit under a store.

| Resource | Operation | Method and path |
|---|---|---|
| Session thread | Archive | `POST /anthropic/v1/sessions/{session_id}/threads/{thread_id}/archive` |
| Memory store | Archive | `POST /anthropic/v1/memory_stores/{memory_store_id}/archive` |
| Memory store | Delete | `DELETE /anthropic/v1/memory_stores/{memory_store_id}` |
| Memory | Delete | `DELETE /anthropic/v1/memory_stores/{memory_store_id}/memories/{memory_id}` |
| Memory version | Redact | `POST /anthropic/v1/memory_stores/{memory_store_id}/memory_versions/{memory_version_id}/redact` |

Archiving and redacting share a shape. Each is a POST request whose path ends with the name of the action, `/archive` or `/redact`. Archive Session Thread and Archive a Memory Store both follow it, as does Redact a Memory Version.

Deleting adds no suffix and relies on the HTTP method. The path that deletes a memory store is also the path that retrieves the store when called with GET and updates it when called with POST. A single memory behaves the same way: its one path accepts GET for retrieval, POST for an update, and DELETE for deletion.

The memory store appears twice in the table because it has both an archive operation and a delete operation. Archiving a store is separate from deleting it, and the two calls differ in method as well as in path.